Short-lived credentials, a separate workspace or cloud account and a fallback for suspended model access appear together on one checklist for organizations approved through Anthropic's Cyber Verification Program. The same checklist names vulnerability management, misuse logging and monitoring, Defense Access only, and data retention turned on, with a pen test before general availability if the offering is exempt from retention. It is the Defense Access tier summary in the Anthropic Cyber Defender Program Requirements, and it does not replace the full text of those requirements.